Some member prices and special packages are offered only to travelers who book directly with a hotel, and one Claude marketplace plugin says it unlocks them. The same listing argues in favor of direct booking in general, closing with the lines "Direct is best. Better rates, better service, better travel." These claims belong to DirectBooker, a hotel search and booking plugin that can be added to Claude.